**Two Claude Tag setups compared: Thread to PR and Company brain**

"The Claude Tag guide for startups," published November 13, 2026, offers example configurations for Claude Tag, which teams use by mentioning @Claude in Slack channels and connecting it to their tools. Thread to PR produces draft pull requests from conversations. Company brain answers questions about how the company works.

| | Thread to PR | Company brain |
|---|---|---|
| Channels | #quick-wins, #bug-bash, #product-feedback, #feature-requests, #ux-papercuts, #tech-debt, #design-polish | #ask-anything, #company-wiki, #product-questions |
| Connectors | GitHub, GitLab, Linear, Jira, Confluence, Notion, Figma, Sentry | GitHub, Notion, Google Drive, Linear, Jira, Confluence, Granola, Metabase |
| Thread rule | One request per thread | One question per thread |
| Routines | Weekly backlog sweep, daily PR roundup, weekly shipped recap | Decision log updates, weekly stale doc check, repeat questions recap |

Five connectors appear in both lists: GitHub, Linear, Jira, Confluence and Notion. GitLab, Figma and Sentry are found only in the Thread to PR example, while Google Drive, Granola and Metabase are found only in the Company brain example.

The Company brain routines match the problem the guide assigns to that use case. Institutional knowledge at a startup, it says, often lives in people's heads, from product billing codes to where onboarding docs are hosted. Claude gives answers along with where they came from, and it tags the owner when it isn't confident. It can also keep knowledge current by writing a thread's decision into the docs the same day and by flagging documents that have gone stale. Decision log updates and the weekly stale doc check correspond to those two upkeep jobs.